An auction house's bidding assistant on the Claude API has to learn, mid-conversation, that a lot was withdrawn. The developer knows that editing the system prompt mid-session invalidates the prompt cache. He also knows the preferred alternative, appending a `{"role": "system", ...}` message to `messages[]`. The trouble is that the model he runs is not among those that support mid-conversation system messages.

For models without that support, the fallback is a `<system-reminder>` text block placed in the user turn. The text of the block could read:

```
<system-reminder>
Lot 212 has been withdrawn. Do not discuss bids on it.
</system-reminder>
```

The new instruction arrives with the next user turn, and the cached system prompt is never edited. Where a model does support the system-role message, that route is the first choice, as the model treats it as an operator-authority instruction rather than user text.